`stop_reason` is a conditional field on both `advisor_result` and `advisor_redacted_result`, the plaintext and encrypted outputs of the Claude Messages API's beta advisor tool. It is present only if the tool definition sets `max_tokens`. The value describes the sub-call in which the advisor model answered the executor model: typically `"end_turn"`, or `"max_tokens"` if the cap was reached. The possible values are those of the top-level Messages API `stop_reason`.

```json
{
  "type": "advisor_result",
  "text": "Close the input channel first...",
  "stop_reason": "end_turn"
}
```